**Q: Do Anthropic's crawlers obey robots.txt?**

Yes. All three of Anthropic's bots, ClaudeBot, Claude-User and Claude-SearchBot, respect "do not crawl" signals, and they do so by honoring the industry standard directives in a site's robots.txt file. That file is where a website tells automated visitors which content they should stay away from.

A standard directive names the bot and then states the rule. This one tells ClaudeBot not to crawl anything on the site:

```
User-agent: ClaudeBot
Disallow: /
```

Because the three bots have distinct names, you can address each separately, permitting the ones you want and limiting the others.